The key for a Claude API prompt cache entry is derived from the exact bytes of the rendered prompt up to a `cache_control` breakpoint. Meaning plays no part in the comparison. If one request emits JSON keys in a different order than another, or lists one different tool, the two stop matching at the first byte that differs. Calling that position N, every breakpoint at a position greater than or equal to N is invalidated.